`trade-study-report`, from the Claude for Manufacturing plugin, checks constraint compliance at Step 5 as a task separate from scoring. A design option that violates a hard requirement is "disqualified, not low-scoring." The skill calls mixing these two ideas a common error and keeps them apart throughout. A disqualified option is left out of the ranked comparison entirely and appears only in its own list, with the violated requirement named.